Claude Free, Pro and Max are consumer products in the classification that Anthropic's Privacy Center applies. The consumer guidance extends to Claude Code as well, on the condition that the account using Claude Code is on one of those three plans. This group is distinct from Anthropic's commercial products, such as Claude for Work and the Anthropic API.